**Q: I figured Claude Code would nag developers who forget to pick a project or cost code. It does, doesn't it?**

Only if your organization requires a tag. On Claude Enterprise, project tags attribute spend to codes such as `cost_code`, and Claude Code usage gets attributed when a project or tag is set. If neither is set, the usage isn't tagged, and without a required tag the developer sees no warning.

Admins should therefore let users know. Developers can set a project with `/project` or add a session tag with `/tags` (both in Claude Code 2.1.345 or later), or set the project with `attributionProject` in a settings file.